An identity administrator has registered the sign-in return address for Claude apps gateway in Okta. His colleague leaves the gateway's own hostname out of the configuration, assuming it will learn its address from headers that the load balancer adds.

It won't. Claude apps gateway, the private endpoint that Claude Code users sign in to through an identity provider (IdP), builds the IdP `redirect_uri` and its discovery document only from `listen.public_url` in `gateway.yaml`. It never uses `X-Forwarded-*` headers for them. The field holds the external `https://` origin and is required for any non-loopback bind, including the `0.0.0.0` bind in Anthropic's AWS example:

```yaml
listen:
  host: 0.0.0.0
  port: 8080
  public_url: https://claude-gateway.internal.example.com
```

The team substitutes its own hostname. The Okta OIDC web application in that example uses the redirect URI `https://<gateway-host>/oauth/callback`. The example is a starting point to adapt, not a supported production deployment.